The 404 on file uploads and downloads is the least descriptive of the errors that the Claude API returns to code in a `limited` cloud sandbox of Claude Managed Agents (beta). Its message does not name the cause, so it is easy to mistake for a missing file. The first check is which organization owns the API key that the request used. If the key belongs to another organization, the upload or download has to move out of the sandbox.